**Q: What do I implement to feed my own video into a Zoom Video SDK session on Linux, and does the SDK tell me which capabilities it supports?**

Implement `IZoomVideoSDKVideoSource`, the video source interface for injection. In the Linux API reference of the Zoom plugin for Claude (`anthropics/knowledge-work-plugins`), its `onInitialize` callback supplies three things: the `IZoomVideoSDKVideoSender` that sends raw video, a list of supported `VideoSourceCapability` values (`supportCapList`), and a suggested capability (`suggestCap`). `onPropertyChange` passes the list and the suggestion again, without the sender. The other callbacks, `onStartSend()`, `onStopSend()` and `onUninitialized()`, take no arguments.

```cpp
class IZoomVideoSDKVideoSource {
public:
    virtual void onInitialize(IZoomVideoSDKVideoSender* sender,
                             IVideoSDKVector<VideoSourceCapability>* supportCapList,
                             VideoSourceCapability& suggestCap) = 0;
    virtual void onPropertyChange(IVideoSDKVector<VideoSourceCapability>* supportCapList,
                                 VideoSourceCapability suggestCap) = 0;
    virtual void onStartSend() = 0;
    virtual void onStopSend() = 0;
    virtual void onUninitialized() = 0;
};
```